**Two forms of the Docker Compose setup command**

The setup command for a Claude Enterprise MCP tunnel on Docker Compose has a short form and a token form, both run on the first host. When no token is needed, as with your own certificate authority (CA), the short form is enough:

```bash
docker compose run --rm -T setup
```

If setup needs a token, or you got a new setup token, run this from the deployment directory and paste the token at the prompt:

```bash
(
  printf 'Setup token: '; read -rs API_TOKEN; echo
  export API_TOKEN
  docker compose run --rm -T -e API_TOKEN setup </dev/null
)
```